**Q: Two hook questions for the TypeScript Claude Agent SDK: can I hook into a teammate going idle or a task finishing, and can a hook tell which agent an event came from?**

Yes to both. Version 0.2.33 of the Claude Agent SDK for TypeScript added the `TeammateIdle` and `TaskCompleted` hook events, along with their input types, `TeammateIdleHookInput` and `TaskCompletedHookInput`.

For identifying the agent, version 0.2.69 added two fields to hook events, and their coverage differs. `agent_id` is provided for subagents. `agent_type` is provided for subagents and also for `--agent`. A hook that needs to cover the `--agent` case should therefore read `agent_type`, since `agent_id` was added for subagents.